The `Authorization: Bearer` header authenticates the Claude Messages API example for Google Cloud (Google managed). Its token comes from gcloud application-default credentials: the shell runs `gcloud auth application-default print-access-token` inside `$(...)` and inserts the output after `Bearer`. The header accompanies the POST to the `:rawPredict` URL on `aiplatform.googleapis.com`.

```bash
-H "Authorization: Bearer $(gcloud auth application-default print-access-token)"
```